One plugin is missing after you loaded a parent folder in Claude Code, and no error appeared. That silence is expected: entries that don't qualify are passed over without any error. Look at the subfolder's name and manifest. To load as its own plugin, it must sit directly inside the parent, its name must not begin with `.`, and it must contain `.claude-plugin/plugin.json`. These rules apply when `--plugin-dir` points to a folder of plugins, supported in Claude Code v2.1.265 or later.